Three engineers at a startup run agents in three ways: one in an interactive terminal, one from scripts and one from application code. All want work to continue until their own reviewer approves it.

In anthropics/cwc-long-running-agents, this means combining two pieces. The default-FAIL contract (`test-results.json` plus `verify-gate`) enforces evidence, and a custom `evaluator.md` prompt decides `PASS` or `NEEDS_WORK`. The loop then lives in the user's code, and its form depends on the surface:

- In Claude Code, a custom Stop hook runs the evaluator as a fresh `claude` process after each turn and blocks on anything but `PASS`.
- Headless, with `claude -p`, a wrapper script calls `claude --agent evaluator -p` between builds.
- In the Agent SDK, the generator and the evaluator are separate `query()` calls, as shown in the `evaluator_optimizer` cookbook notebook.